**Why a long-running migration agent stops narrating**

An engineer built an agent on Claude Sonnet 5.6 that moves an old codebase to a new framework, reading and editing dozens of files in a row. Users complain that the activity panel stays blank for long stretches while the edits continue.

That panel shows progress updates, a beta Claude API feature: brief notes that arrive as `thinking` blocks right before the tool call they introduce. Claude Sonnet 5.6 writes fewer of them during long chains of tool calls, so an agent doing this much consecutive work can go quiet. A tool call has at most 1 update ahead of it and may have none.

The engineer has two remedies: ask for updates in the system prompt, or remind the agent once it has been silent. The text itself comes back with `display: "updates"` plus the `thinking-display-updates-2026-08-18` beta.